**`managedMcpServers` and Claude Code's other MCP restrictions**

`managedMcpServers` servers, the remote MCP servers an administrator provides to Claude Code users on v2.1.259 or later, bypass two restrictions. They skip the check against `allowedMcpServers`, the allowlist, and they keep loading when `strictPluginOnlyCustomization` locks the `mcp` surface. The denylist still applies: a matching `deniedMcpServers` entry, placed in either managed settings or user settings, blocks a provided server.